Two administrators compare notes. Kwame runs Claude Enterprise for a retail chain and wants store staff unable to post workflows company-wide, while headquarters can still roll out official ones. Yuki runs it for a twelve-person design studio and wants contributions to appear with no waiting. Both needs map to the Publishing setting, which governs member submissions of skills (packaged workflows Claude loads when needed) and plugins (bundles of skills and other components) to the organization library. Kwame chooses "Off": members cannot submit anything, though Owners can still add skills for the whole organization directly, so headquarters keeps its route. Yuki chooses "Open": submissions can publish without review. A third value, "Requires review", exists for organizations that want submissions to wait for approval.